`state_changes` is an optional array in the `browser_state` block of the Claude API's beta Messages endpoint, the block that describes the caller's browser after a browser toolset member call. It reports tabs opened during the call and downloads that started, completed, or failed or were cancelled. When present, the array holds between 1 and 200 items. A call with nothing to report omits the field entirely and never sends an empty list.